Too many permission requests teach people to tap through them, at times without giving them adequate thought. Anthropic calls this approval fatigue and describes it as a serious issue for an agent that must ask at the right cadence. It gives this as the reason it put a lot of time into tuning how frequently Claude Duet, its agent that works while the user is away, asks for approval. Further adjustment over time is planned.